Writing a small HTTP wrapper for his team's admin tooling, Farid has to decide which Anthropic-specific headers to support on the call that edits a bot identity, and whether to make them mandatory arguments.

The Claude API's Update Service Account endpoint, `POST /v1/organizations/service_accounts/{service_account_id}`, lists two headers, and both are optional. `anthropic-version` is a string, and `anthropic-beta` is an array of `AnthropicBeta` values. Farid models the first as an optional string and the second as an optional list. A typical request sets the version like this:

```bash
-H 'anthropic-version: 2026-10-21'
```

Authentication is a separate matter and is not optional. His wrapper must send an OAuth access token with the `org:admin` scope as a bearer token in the `Authorization` header, since the endpoint does not accept Admin API keys.